**Files to gather before a grant report in Claude for Nonprofits**

*Using /grant-reporting in Claude Cowork tomorrow. What should I have ready?*

Gather four things:

1. The funder's report form or template
2. Your award letter or grant agreement
3. Your outcomes for the reporting period
4. Your spending, broken out by budget line

The /grant-reporting skill in the Claude for Nonprofits plugin follows the funder's form, reports your outcomes against each goal in the award letter, and reports your spending against each budget line. It takes its figures from the documents you provide, so a figure that those documents don't contain shows up in the draft as a placeholder in brackets for you to fill.